A developer at a translation agency copies Anthropic access events into a reporting tool and wants to confirm each row matches what was originally committed.

Inclusion proofs in the Access Transparency transparency log (beta, read through the Compliance API) do this. Each event becomes a leaf: a version byte followed by canonical JSON. The verifier reads every Access Transparency event the Activity Feed serves. For each new one, it rebuilds the entry under every leaf version whose fields include all optional fields the event has as strings, hashes each as `SHA-256(0x00 || entry)`, and fetches the inclusion proof.

From each leaf hash, it walks the audit path at the event's index up to the root hash of the checkpoint, the log's signed summary. One match is enough to verify the event. If none reproduces the root, the served event is not the event the log committed.